Every Friday, a solo developer who builds tools for a tenants' advice office skims a few Claude-generated lease summaries and decides by feel whether his latest prompt change helped. He wants something more dependable, but no single test seems to cover everything.

The approach in the Claude Cookbook guide "Summarization with Claude" (August 7, 2024) is to combine several kinds of check. It uses automated metrics such as ROUGE scores, regular expressions (text patterns matched in code) and task-specific criteria. The guide notes that the most effective approach often involves a tailored combination of techniques suited to the particular summarization task. For his leases, he might run an automated metric, write a pattern that confirms a date appears in each summary, and list the points that an adviser must always find. A different kind of document would call for a different mix.